**`attested_by`: contents and the three `null` cases**

`attested_by` names the attesting person inside a Security posture `attestation` from the Claude Compliance API:

```json
"attested_by": {
  "type": "user_actor",
  "user_id": "user_01WxYzAbCdEfGhJkMnPqRsTu"
}
```

`type` is always `user_actor`, and `user_id` begins with `user_`. The field is `null` when the Compliance Access Key holds neither `read:compliance_user_data` nor `read:org_audit`, when the person's account has been deleted or is being deleted, or when the endpoint does not return who attested for the organization.